**`allowedPluginMarketplaces` (Claude Desktop on 3P)**

`allowedPluginMarketplaces` is the setting that lists plugin marketplaces (catalogs of Claude plugins) when Claude Desktop on 3P is configured through MDM or a bootstrap server. Its value is an array with one object per marketplace, which a macOS profile or the Windows registry stores encoded as a string. The array below holds a GitHub marketplace whose plugins install automatically and an HTTPS marketplace whose plugins users choose for themselves.

```json
[
  {
    "source": "github",
    "repo": "acme-corp/claude-plugins",
    "ref": "a1b2c3d4e5f6a7b8c9d0e1f2a3b4c5d6e7f8a9b0",
    "credentialKind": "userGit",
    "installationPreference": "auto_install"
  },
  {
    "source": "url",
    "url": "https://plugins.acme.example.com/claude/marketplace.json",
    "credentialKind": "inferenceCredential",
    "installationPreference": "available"
  }
]
```